Callers to a marina's berth-booking assistant give their boat's name a few messages into the chat, and only then does the backend look up that owner's saved notes and try to hand them to the running agent. That ordering cannot work in Claude Managed Agents (beta).

A memory store, the workspace-scoped memory that lasts across sessions, can be attached to a session at creation time and at no later point. The backend has to identify the owner first, then call `client.beta.sessions.create` (Python or TypeScript) with this entry in `resources[]`:

```json
{"type": "memory_store", "memory_store_id": "<the owner's store ID>"}
```

Former berth holders need one extra check. If an owner's store was archived when the lease ended, it can't be attached to a new session, and archiving has no undo, so a returning owner needs a store that is not archived.